**Cheap triage, careful analysis**

*We run two jobs through the Claude API from C#: quick ticket tagging, where spend matters, and root-cause write-ups, where quality matters. Which request settings let me tune that balance per job?*

Use an effort level and adaptive thinking together on the same request. In the Claude C# SDK, effort is set under `OutputConfig`, and adaptive thinking is enabled by assigning a `ThinkingConfigAdaptive` to `Thinking`. Combined, they are the SDK's cost-quality control.

```csharp
OutputConfig = new OutputConfig { Effort = Effort.High },
Thinking = new ThinkingConfigAdaptive(),
```

Both lines go in the `MessageCreateParams` initializer. Since they are request properties, each job can carry its own level from `Effort.Low`, `Effort.Medium`, `Effort.High` and `Effort.Max`. You could try `Effort.Low` for tagging and `Effort.High` for the write-ups, then compare results and cost.